**Comparison: Managed Agents memory stores on four platforms**

Four platforms offer memory stores for Claude Managed Agents, all in beta, but they differ in how the agent reaches a store. A memory store is a workspace-scoped collection of text documents that persists between sessions.

| Platform | What to know |
|---|---|
| Claude API | An attached store is mounted as a directory in the session's sandbox. |
| Amazon Bedrock | The agent works through memory tools run by the service, with no mounted directory. Memory store requests use the `managed-agents-2026-04-01` beta header, and `agent-memory-2026-07-22` must be left off. AWS's documentation covers setup. |
| Claude Platform on AWS | Sessions on self-hosted environments cannot attach memory stores. |
| Claude Models on Google Cloud (Anthropic managed) | Memory stores are unsupported for sessions on self-hosted environments. |

**Self-hosted sandboxes.** Where self-hosted sessions can use memory, the directory is a copy and not a live mount. The environment worker downloads every attached store into the sandbox ahead of the agent's tool runs, then keeps the copy synchronized with the store.

**Data retention.** Sessions are stateful resources, and their transcripts remain until you delete them. The feature is not eligible for zero data retention (ZDR), with one exception: self-hosted Managed Agents under Legacy ZDR.

**Supported models, by family.**

- Fable: `claude-fable-5-2`, `claude-fable-5-1`, `claude-fable-5`
- Mythos: `claude-mythos-5-2`, `claude-mythos-5-1`, `claude-mythos-5`, `claude-mythos-preview`
- Opus: `claude-opus-5-6`, `claude-opus-5-5`, `claude-opus-5`, `claude-opus-4-8`, `claude-opus-4-7`, `claude-opus-4-6`, `claude-opus-4-5-20251101`
- Sonnet: `claude-sonnet-5-6`, `claude-sonnet-5-5`, `claude-sonnet-5`, `claude-sonnet-4-6`
- Haiku: `claude-haiku-5-5`, `claude-haiku-4-5-20251001`